**root-cause-capa: logging a refused removal**

The root-cause-capa skill in Anthropic's Claude for Manufacturing plugin tells Claude to refuse a request to remove a recurrence from the customer version of an 8D report, and to record the request in the redaction diff as requested by, what, refused, why. A refusal that lives only in the chat is invisible to the quality owner who approves the diff and to the auditor who reads it later. If the pack is still blocked and no diff exists yet, Claude is to emit a "Pending redaction log" with the same entry straight away.